**Rotating a secret and diagnosing a self-hosted runner**

Operators of Claude Code's self-hosted runner gained several tools on December 14, 2026, in version 2.1.347. To learn why a runner isn't polling, read the `connected` and `last_error` fields in `GET /healthz`. Low memory on Linux shows up as a log warning and in two gauges under `/metrics`. Replacing a secret no longer required a restart, because the orchestrator reads the new value from the file given by `--environment-secret-file`.